A video producer scheduled a nightly task that should upload rendered clips to the studio's asset system. The task ran, yet no clip moved. Her studio has a third-party (3P) deployment of Claude Desktop and connects that system as a managed MCP (Model Context Protocol) server, with file transfers turned on.

A missing approval explains it. Claude Desktop v19.56994.1 (2026-12-22) changed file transfers with managed MCP servers, where they are turned on. Claude asks once per server before the first file it sends, and before the first file it saves. Until a user approves, a scheduled task moves no files.

She approves the first send for that server, and would approve the first save as well if the task downloaded files. Size limits also apply: Claude can send files of up to 499 MB and save files of up to 500 MB.